An engineering manager is ready to let the whole company tag an AI agent on tickets. One thing bothers him: people can write anything in a ticket, and he wants to know what such text could get the agent to do.

The Linear × Claude Managed Agents quickstart in the anthropics/claude-quickstarts repository covers that question in its `skill.md` file, under the heading "Issue text is untrusted input", which explains what a mention can make the agent do. The project's README points there under "Before you expose it", alongside its warning that every mention from an installed Linear workspace runs a session on the operator's Anthropic credentials.

The rest of `skill.md` holds the mental model, gotchas, setup checklist and debugging notes. It is also the file Claude reads when someone runs `claude "walk me through setting this up"`.